**Automatic approvals of spend-limit increases in Java**

Spend-limit increases that were approved automatically started to be reported through the Anthropic Java SDK on 2026-12-10. Two versions carry that date, 3.20.0 and 3.21.0, and this feature belongs to the second. Alongside it, version 3.21.0 introduced one new API error code, whose name is `mcp_server_name_invalid`.